"Access to MCP tunnels" is something a Claude Enterprise organization must have before it can set up a new tunnel, and your Anthropic account team is who you ask for it. The request belongs in the final step of the "This is a beta tunnel" leak response for a research preview tunnel. You contact the account team after the permanent archive, and if the tunnel's page in claude.ai showed no banner, you ask for this access as well.